A newsroom tool written in Go lets Claude retrieve web pages that reporters cite. Fatima, its developer, lumps every retrieval failure into one generic message, and she wants oversized content to be told apart from other failures.

The retrieval is done by the web fetch tool (`web_fetch`), and two releases of the Anthropic Go SDK extended it. Version 1.72.0 (2026-09-10) added the `content_too_large` error code for the tool. With that version or a later one, Fatima can give `content_too_large` its own branch in her error handling and show reporters a specific message.

Version 1.73.0 (2026-09-15) added `url_sources` to the web fetch tool, so upgrading to 1.73.0 brings both additions. If she later moves the work to Managed Agents, a different version applies: `url_sources` was added to the Managed Agents `web_fetch` tool config in 1.79.0 (2026-10-07).